**Why `^1.2.3` or `1.x` cannot be an MCP server's version**

Strings like `^1.2.3`, `~1.2.3`, `1.x`, `1.2.*`, `1 - 2` and `1.2 || 1.3` cannot serve as the version string in a Model Context Protocol (MCP) server's `server.json`. The same is true of the comparison forms `>1.2.3`, `<1.2.3`, `>=1.2.3` and `<=1.2.3`. To prevent errors, the MCP Registry, which is in preview and otherwise supports any format, prohibits all of them because each appears to be a version range.